**Will Claude eliminate manual triage for weird, ambiguous tickets?**

Expect a potential reduction, not a promise of zero. Claude's natural language processing lets it interpret context and nuance in support tickets better than traditional machine learning (ML) systems do. Those systems often struggle with outliers and ambiguous inputs, and they frequently misclassify them or fall back on a catch-all category.

Think of a ticket that could be read as either a bug report or a how-to question. Reading the context is what helps in such a case. The result is potentially fewer misrouted or unclassified tickets that require manual intervention. If handling edge cases more effectively is your goal, that is a good reason to choose Claude over traditional ML for ticket routing.